The security lead at a publishing house is about to approve a firewall ticket for Claude Desktop on third-party (3P). The attached text file was exported from the **Egress** section of the in-app configuration window, and the requester calls it complete. The lead wants a checklist of what could be missing.

That exported list may need these additions, each only where it applies to the devices:

- Hosts for optional features, including hosts that the **Egress** list can leave out
- Hosts for in-app AWS sign-in
- Hosts for an AWS profile that uses IAM Identity Center
- Hosts that a credential helper script calls
- The Enterprise Admin Console's required hosts
- Hosts for security updates for the virtual machine of tasks
- Hosts for certificate checks on Windows devices
- Sentry hosts, and earlier update hosts and ports, for earlier versions of Claude Desktop

Since the editors use Windows laptops, the certificate-check hosts go on the ticket.